**Q: Shortest working example of sending Claude a prompt from Python and printing the answer?**

With the Anthropic SDK for Python (`pip install anthropic`, Python 3.10 or later), call `client.messages.create()` and pass it `max_tokens`, `messages` and `model`. The reply is in the `content` attribute of the returned message:

```python
from anthropic import Anthropic

client = Anthropic()

message = client.messages.create(
    max_tokens=1024,
    messages=[
        {
            "role": "user",
            "content": "Hello, Claude",
        }
    ],
    model="claude-opus-5-6",
)
print(message.content)
```

Here `messages` holds your prompt as a user message, `model` selects `claude-opus-5-6`, and `max_tokens` is set to 1024. No key appears in the code because the client uses the `ANTHROPIC_API_KEY` environment variable by default, so set that variable before running the script.